**Our firm already has a commitment with Anthropic. I assume Rogo would be a completely separate purchase that can't draw on it?**

That assumption is mistaken. Rogo, a finance research platform powered by Claude, is available through the Claude Marketplace, and an organization with an existing Anthropic commitment can apply that commitment to buying it. The condition is that the commitment already exists, which is the case for your firm. Rogo's Claude Marketplace listing invites prospective buyers to contact the team to find the right path for their organization.